For an afternoon of writing, novelist Ingrid wants Claude to work with her manuscript in Google Docs while leaving her email and calendar out of the conversation. Claude's Google connectors can be switched individually, so she doesn't have to take all or none. There are six of them: Gmail, Google Calendar, Google Drive, and the separate Google Docs, Google Sheets, and Google Slides connectors used for live editing. From below the chat interface, she clicks the plus sign, hovers over "Connectors," and toggles each connector on or off. She leaves Google Docs on, turns Gmail and Google Calendar off, and can toggle them back on in the same menu when she wants help with messages or scheduling.